**spiffe-helper and daemon mode**

spiffe-helper runs in daemon mode by default, so a configuration line reading `daemon_mode = true` states the default explicitly and changes nothing. The utility connects to the SPIRE Agent socket, fetches a JWT-SVID (a signed workload identity token) for a given audience, and writes it to a file. Before the token expires it fetches another. Workloads that federate with the Claude API rely on this cycle because SPIRE's built-in JWT-SVID lifetime is 5 minutes, short enough to require continuous rotation.